# Case Study: Reading the Date Beside Claude Haiku 4.5

A developer with a ticket classifier on the Claude API sees "Not sooner than October 15, 2026" beside `claude-haiku-4-5-20251001` and assumes the model shuts off that day. The status column says otherwise. Claude Haiku 4.5 is listed as Active, which means fully supported and recommended for use. It is not marked Legacy, the state for a model that gets no more updates and might be deprecated later, and it has no deprecation date.

The date is a lower bound. An actual retirement would be announced first on Anthropic's model deprecations page (platform.claude.com/docs/en/about-claude/model-deprecations), which pairs each API deprecation with a recommended replacement, and publicly released models receive at least 60 days' notice.

The other Active Claude 4-generation models read the same way, with earliest dates in 2027: `claude-opus-4-6` on February 5, `claude-sonnet-4-6` on February 17, `claude-opus-4-7` on April 16 and `claude-opus-4-8` on May 28.

The developer decides to prepare anyway. If a model is deprecated, its traffic may go to the recommended replacement or to another active model, provided the move is finished before the retirement date, and thorough early testing shows how the new model handles the real task. The developer lists Active candidates with later earliest dates:

- `claude-haiku-5-5`, not sooner than October 7, 2027
- `claude-sonnet-5-5`, not sooner than September 28, 2027
- `claude-opus-5-5`, not sooner than September 22, 2027
- `claude-fable-5-1` and `claude-mythos-5-1`, not sooner than September 1, 2027

A batch of labeled tickets becomes the test set. These dates hold for Anthropic-operated platforms; partner-operated ones may differ.